**I've managed Tumblr schedules for years. I assume the calendar skill in the Tumblr Posts Skills plugin lumps queued and scheduled posts together?**

It keeps them apart. The listing for Tumblr Posts Skills - Automations.app, a plugin in the Claude marketplace, says the tumblr-editorial-calendar skill distinguishes regular queue slots from fixed-time scheduling. That is one of three jobs in its description. The main one is planning a Tumblr publishing calendar that is achievable, and the third is preserving draft states. The skill lines up with the plugin's overall description, which names queue-ready editorial calendars among the things its 14 Agent Skills cover.